A client reading the stream of a Claude Managed Agents session can see waiting tool calls arrive from subagents and from workflow-run threads as well as from the primary thread, each as it comes. This happens when the session has `async_tools` enabled, the setting under which an agent continues while calls are open, since it spans all three. The thread of an advisor isn't affected by the setting, and neither is the thread of an outcome evaluation.